The email-sequence skill in Anthropic's Marketing plugin (knowledge-work-plugins repository) expresses each email's timing in days, counted from the trigger event or from the previous email. It also has Claude note whether timing should adjust to engagement, as in "send sooner if they opened but did not click". Separate segment/condition notes state who receives the email and who skips it, including behavioral or attribute-based conditions such as "only send to users who have not completed setup".